For a narrowly tooled worker to be the one that handles both direct delegation and dynamic workflow runs in Claude Managed Agents (beta), the restriction has to be written in two places. The coordinator otherwise can use agents it defines itself, which carry its model and every one of its tools. In the `multiagent_20261001` block, name the worker in `workflows.predefined_agents` as well as in the `subagents` roster. Then, with workflows on, set `"inline_agents": {"type": "disabled"}` under `subagents` and again under `workflows`. The same steps pin a team to cheaper workers.